Apache 2.0 is the license to record when a team lists the dependencies of a Swift app that uses Claude through Apple's Foundation Models framework. It covers the beta package that conforms Claude to the framework's `LanguageModel` protocol so that `LanguageModelSession` can drive it. That package is named Claude for Foundation Models, and its GitHub repository is called `ClaudeForFoundationModels`.